**Finding the environment ID and minting its key**

Minting an environment key for the claude-quickstarts webhook demos is done in the Console, by opening Environments, then the environment, then Keys. That step needs the environment's `env_...` ID first. IDs are indexed by the path of the file declaring each resource, so the environment's entry sits under `./environments/webhook-demo.yaml` and can be read with `jq`:

```sh
jq -r '.resources["./environments/webhook-demo.yaml"].id' claude-lock.json
```

The file queried here is the lockfile, `claude-lock.json`.